**Claude Security: reported usage since its public beta began**

Claude Security, Anthropic's tool for finding vulnerabilities in code, entered public beta in April. By the time Anthropic announced a new version on October 21, 2026, the company reported that thousands of organizations had used the product and that they had found over a million vulnerabilities with it. Both figures are Anthropic's own and cover the period from the April launch of the beta to that announcement.